The mid-conversation system message is the tool for requiring a particular call on the current turn with Claude Fable 5.2, where forced `tool_choice` returns a 400 error. Place this `role: "system"` message after the latest `user` turn. Its text should name the tool, state that the call is required for this turn, and tell Claude to open its response with that call. Because no earlier turn is edited, prompt cache hits and thinking blocks remain valid. The technique applies only on platforms that support these messages.